**Tool annotations are metadata, not enforcement**

Tool annotations in the Claude Agent SDK, such as `readOnlyHint`, `destructiveHint`, `idempotentHint` and `openWorldHint`, describe a custom tool but do not restrict it. The handler, which is the function that runs when Claude calls the tool, does whatever its code does. A tool marked `readOnlyHint: true` can therefore still write to disk. This holds in both TypeScript and Python, so keep each annotation accurate to the handler it describes.